**`not_enabled`, `not_supported`, and `null` under `content` (Inference hooks)**

`not_enabled`, `not_supported`, and `null` are the possible `reason` values when a file frame's `content.type` is `not_sent`. The first means the Claude Enterprise organization hasn't turned content on, the second means the upload route doesn't send content, and `null` covers cases where neither applies.

```json
"content": {
  "type": "not_sent",
  "reason": "not_supported"
}
```

The AI security server still returns a verdict, applying its own policy to the other fields of the frame. The Microsoft Purview label report in `sensitivity_labels` doesn't depend on whether the file was included. File checks are in beta.